**In the model picker of Claude Desktop on 3P, is there a single switch so people only see the big-context version of each model that has one?**

Yes, the boolean managed-configuration key `modelPrefer1mContext`, shown in the app as "Use 1M wherever it's available" and supported since version 1.28929.0. With it on, each model that offers a 1M-token context appears in the picker with only its 1M option. What counts as offering 1M depends on your setup. If you list models in `inferenceModels`, a model qualifies when its entry sets `supports1m`, which you should set only if the deployment accepts 1M-token context for that model. If there is no list, a model qualifies when your gateway's model list marks it as offering 1M.